Farah builds internal tooling for a publishing company. A later step in her GitHub workflow has to act on Claude's answer as typed fields, and she has started writing loops that dig through the whole run log to find them.

The README of the Claude Code Base Action, which runs Claude Code within GitHub Actions, recommends a different path for typed automation output. She passes `--json-schema` in `claude_args`, the input that hands arguments directly to the Claude CLI. She then reads the step's `structured_output` output instead of parsing the full execution log:

```
steps.<id>.outputs.structured_output
```

Here `<id>` is the `id` she gave the step that runs `anthropics/claude-code-base-action@beta`. The `structured_output` output is a JSON string containing the structured output fields, and it is described as holding them when `--json-schema` is provided in `claude_args`. Farah can then drop her log-parsing code.